# Briefing: "What's new in Claude Code" at Code w/ Claude 2026

"What's new in Claude Code" was a session at Code w/ Claude 2026. Its subject was Claude Code, and its format was a summary lasting twenty minutes.

Anthropic's listing on claude.com describes the session in one line: "A twenty-minute summary of what's new in Claude Code: what shipped, why we built it, and how to get started." That description breaks into three parts:

1. **What shipped.** The session reported on what had been released in Claude Code.
2. **Why it was built.** It gave the builders' reasons for that work, which the listing puts in the first person as "why we built it."
3. **How to get started.** It covered the way to begin using what was new.

The session was recorded, and the recording is available to watch. The listing offers it under the label "Watch recording" at https://claude.com/code-with-claude/session/ldn-whats-new-in-claude-code, a page titled "What's new in Claude Code | Session | Code w/ Claude 2026".